`REPORT_HEADER` is the Python template string that opens the evaluation report in the Claude Cookbook "Tool evaluation" notebook (September 10, 2025). It presents four summary metrics for the whole run. Accuracy appears as correct over total with a percentage, followed by the average task duration in seconds, the average number of tool calls per task, and the total number of tool calls.

```python
REPORT_HEADER = """
# Evaluation Report

## Summary

- **Accuracy**: {correct}/{total} ({accuracy:.1f}%)
- **Average Task Duration**: {average_duration_s:.2f}s
- **Average Tool Calls per Task**: {average_tool_calls:.2f}
- **Total Tool Calls**: {total_tool_calls}

---
"""
```